Whiteboard-style work on Padlet, the visual board platform, uses the format called Sandbox. Users who want to handle Sandbox boards from a conversation with Claude face a limitation, because full support for that format is not yet available. Padlet's other board formats do work, as stated in the Claude marketplace listing for the Padlet connector.